Marisol runs a flower shop and wants to know what customers are unhappy about, but she is unsure which of her tools she must hook up first. The review-reputation skill in Anthropic's Small Business plugin (GitHub repository anthropics/knowledge-work-plugins) names one required backbone source, and it can come from any of three categories. The first is a CRM: HubSpot, Monday.com, Salesforce or Zoho CRM. The second is a payments connector: PayPal, Square or Stripe. The third is a storefront: Shopify or Square. Marisol takes card payments through Square, which appears in two of the categories, so that one connection covers the requirement. Every other source only deepens the analysis. The skill's sources reference also says that the skill works on day one with nothing connected at all, so she could begin before linking Square.